**Does the Zoom plugin for Claude have any help for when the virtual agent misbehaves on a website?**

Yes. The Zoom plugin is a partner-built Claude plugin for planning, building and debugging Zoom integrations, kept in Anthropic's knowledge-work-plugins repository on GitHub. Its virtual-agent skill includes a web troubleshooting page titled "Web Common Issues", stored at `partner-built/zoom-plugin/skills/virtual-agent/web/troubleshooting/common-issues.md`.

That page covers four problems:

- `window.zoomCampaignSdk` is undefined.
- CSP (Content Security Policy) blocks the SDK.
- A campaign is not triggering.
- Third-party link behavior.

Each of the four problems comes with two short checks or recommendations to work through.